To ask about governed company data in everyday words, without learning a query language or searching dashboard after dashboard, an organization that uses Sisense can link its analytics to Claude. Claude's replies then rest on the models kept up by the company's own data team. The Claude marketplace lists the connector that provides this link under the name Sisense MCP, with the line "Ask your Sisense natural language questions, get visuals and insights".